**Could I declare the browser toolset twice, once with read-only actions and once with clicking enabled, and let Claude pick?**

That isn't allowed. A Claude Messages API request can hold one browser toolset entry and no more, so `browser_toolset_20260801` appears a single time in `tools`. Which actions Claude is offered is controlled inside that one entry, through its `configs` object, where individual members can be enabled or disabled.

A related restriction applies to names: no other entry in the same request may be called `browser`. If one of your custom tools uses that name, rename it before adding the toolset. Sharing a name with a member, such as `screenshot`, is fine, because `toolset_name` distinguishes those calls.